**A complete `approle` block and its Vault policy**

`approle` logs a self-hosted Claude Managed Agents server in to HashiCorp Vault with two values. The role ID is written in the settings, and the secret ID is read from a file:

```yaml
secret_store:
  type: hashicorp_vault
  address: https://vault.internal:8200
  prefix: cma-server/prod/
  approle:
    role_id: <role-id>
    secret_id_file: /run/vault/secret-id
```

Access to the secrets comes from a policy. Replace the placeholders in the archive's `iam/hashicorp-vault-policy.hcl`, and attach the policy to the identity that the server runs as.